**A colleague keeps mentioning "Dives" when she talks about using MotherDuck with Claude. My guess is that they're charts you can keep and pass around. Is that close?**

That's close. Dives are interactive visualizations, and the MotherDuck integration in the Claude marketplace can create them. Their purpose is to let you save an answer and share it with your team. The MotherDuck listing adds one more property: a Dive stays up to date with your latest data, so what your teammates see follows the data in your MotherDuck data warehouse.